**Q: `git push` from my Claude Desktop Code session gives `Permission denied (publickey)`. The error says nothing about a sandbox, so it has to be my SSH key, doesn't it?**

Not necessarily. When saved SSH and cloud logins are hidden from sandboxed commands, `git push` over SSH fails with an error that doesn't name the sandbox, and `Permission denied (publickey)` is one such error.

In Claude Desktop 18.57950.2 and later, logins like `~/.ssh` are hidden when Claude Code's own settings turn on the sandbox, or when Claude Code managed settings tighten it, for example with `sandbox.failIfUnavailable` set to `true`.

Where only Claude Desktop's own policy turns on the sandbox, sandboxed commands can still read these logins. The exception is when `blockReadsOutsideWorkingDirectories`, which limits reads outside the working directories, hides them.